An expected answer in the eval for a pottery studio's glaze assistant lists the wrong firing temperature, so correct replies from Claude were marked down. The developer corrects it and assumes that the whole baseline must now be paid for twice.

That second model run is unnecessary. The `/claude-api hillclimb` workflow, a loop that changes a Claude-powered app and re-scores it on a fixed eval, has each eval run save the full transcript of every case. The assistant's answers have not changed; only the standard that they are judged against has. After the rubric or ground truth is fixed, the developer re-runs just the judge (the grader that scores answers) on those stored transcripts and updates the baseline grades in place. The timing matters: this re-grade happens before round 1, so that later rounds are compared with a correctly graded starting score.